Leila heads purchasing at a retail chain. The supplier write-ups that reach her desk are lists of observations with no decision, and when her security and legal colleagues want to check a claim, they have to reread the whole document packet.

The remedy in Claude Cowork is to ask for the decision and the evidence in the vendor review prompt:

```
Write the review memo with a clear go or no-go and the required mitigations with owners. Cite the source document and section for every finding.
```

"Clear go or no-go" plus "required mitigations with owners" yields a memo that procurement can act on without further interpretation. "Cite the source document and section" makes it auditable: every finding traces back to a page in the SOC 2 or a clause in the DPA, so security and legal can verify it without going through the packet again.